Google Cloud Run is hosting option B for the Agent Battle event server in anthropics/cwc-workshops. It has no persistent disk, and board state is held in memory and on local disk, so the host keeps min and max instances at 1 and treats the admin panel's Download backup button as a safety net. A second command sets `PUBLIC_URL` to the URL that the deploy prints:

```bash
gcloud run deploy agent-battle \
  --source . \
  --region asia-northeast1 \
  --allow-unauthenticated \
  --min-instances 1 --max-instances 1 \
  --set-env-vars WORKSHOP_KEY=$(openssl rand -hex 16),MC_SEED=611578087908456433,EVENT_NAME="Agent Battle — Tokyo" \
  --set-env-vars ADMIN_KEY=$(openssl rand -hex 16)
gcloud run services update agent-battle --region asia-northeast1 \
  --set-env-vars PUBLIC_URL=https://<printed-url>
```